A text-adventure game uses Claude Opus 4.8 as its narrator. When the player enters a new chapter, the operator's instructions need to change partway through a long conversation. The developer has been disguising those instructions as player messages, and wants to know whether a proper mechanism exists on the cloud the studio uses.

Mid-conversation system messages fit this need: they are system messages placed partway through a conversation. According to the availability stated on July 15, 2026, which corrected earlier notes, the supported models are Claude Fable 5, Claude Mythos 5, and Claude Opus 4.8. The supported platforms are the Claude API, Claude in Amazon Bedrock, and Claude Models on Google Cloud (Google managed). The feature needs no beta header, so the studio can use it with Claude Opus 4.8 on any of those three platforms without adding one.